Headers only, and Notion's API only: a Claude Managed Agents sandbox can be held to those two limits when it uses a vaulted Notion key. The host limit is a `networking` object of type `limited` that lists `api.notion.com`. The header limit is an `injection_location` with `header` true and `body` false. Both sit in the `auth` object of an `environment_variable` vault credential, a type that self-hosted sandboxes do not support:

```json
{
  "display_name": "Notion API key for sandbox",
  "auth": {
    "type": "environment_variable",
    "secret_name": "NOTION_API_KEY",
    "secret_value": "ntn_your-secret-here",
    "networking": {
      "type": "limited",
      "allowed_hosts": ["api.notion.com"]
    },
    "injection_location": { "header": true, "body": false }
  }
}
```